**Finding a laptop's actual upload ceiling**

A help desk technician at a university has been uploading test skills of different sizes to work out where a professor's app starts refusing them. The laptop runs Claude Desktop on third-party (3P) with skill scanning on, and the size limits depend on the app version and the organization's model list.

Trial and error is unnecessary, because the diagnostic report states the limits. On a device that has scanning on:

1. Go to **Help > Troubleshooting > Generate Diagnostic Report**.
2. Click **Export to file**.
3. Open `skills.txt` in the saved `.zip` file.
4. Find the line that starts with this text:

```
Scan size limits in force:
```

That line gives both limits. The numbers are in bytes, so the technician converts them before comparing them with the professor's file sizes.